**Plans that can submit to Anthropic's directory**

Pro, Max, Ultra, Team, and Enterprise are the Claude plans that allow submissions to Anthropic's directory, the catalog of plugins and connectors that people browse inside Claude. The submission is made from a claude.ai account on one of those five plans. Free accounts can't submit. On Team and Enterprise, the member's role also matters: an Owner can submit, and an Enterprise Owner can grant the Directory permission to others.